**Q: What's the object I get back from awaiting a list call in `@anthropic-ai/sdk`? It isn't an array, and `.map()` fails on it.**

It is a page: one slice of a paginated Claude API list. In the Anthropic TypeScript SDK, the items of that page are in `page.data`. Two methods move you forward: `page.hasNextPage()` says whether more pages exist, and `await page.getNextPage()` fetches the next one.

```typescript
let page = await client.messages.batches.list({ limit: 20 });
for (const messageBatch of page.data) {
  console.log(messageBatch);
}

while (page.hasNextPage()) {
  page = await page.getNextPage();
  // ...
}
```

Declare `page` with `let`, because the loop reassigns it. If you want every item and don't care about page boundaries, use `for await ... of` on the list call instead.